Tomás, a technical writer, had been using Claude in VS Code with his personal account. His employer now wants him on the company's own gateway, but when he opens the chat panel he sees his last conversation about a style guide, with no login screen anywhere.

In the Claude Code VS Code extension, the way back to sign-in runs through the prompt box at the bottom of the chat panel. Tomás types `/` there and picks **Sign in to Cloud gateway** from the list. Should that entry be absent, he chooses **Switch account**, which also brings up the sign-in screen.

This route is for organizations running a Claude apps gateway. It works on Claude Code v2.1.316 or later, and only after the gateway URL has been set on his computer.